# Rosters and dynamic workflows in Claude Managed Agents

Claude Managed Agents (beta) gives one agent two ways to put other agents to work inside a session. Both are configured in the agent's `multiagent` block, on the `multiagent_20261001` type.

The first is the **roster**, written as `subagents.predefined_agents`. With a roster, the agent hands well-scoped tasks to cheaper workers or to specialists, each of which brings its own system prompt and tools. Every roster agent works in a session thread of its own, meaning a context-isolated event stream, and a developer can list and stream those threads. An agent with a roster can also have an advisor, a model it consults mid-turn.

The second is **dynamic workflows**, switched on with `"workflows": {"type": "enabled"}`. A workflow is a program the agent writes to run many agents in phases and combine their results, and the server executes it in the background as a workflow run. The agent starts a run when its `system` prompt says the task calls for one: work with many pieces, parallel work, or a long task that should finish sooner. The developer follows the run phase by phase and can read each of its threads.

The two mechanisms are independent. Dynamic workflows work with or without a roster and with or without an advisor. A run never draws on the roster; its workflow uses the agents named in `workflows.predefined_agents` and any agents it defines for itself.

Scale often settles the choice. A session holds 25 child threads at once, so a roster facing more pieces than that would have to process them in batches. Such a task always calls for a workflow run.

On Amazon Bedrock, `multiagent` accepts only the older `coordinator` type, which cannot start workflow runs, and advisor models are not available there.